**Q: My MCP client only knows the older protocol with the handshake. What happens when it connects to an upgraded server that speaks both versions?**

The two sides talk in the older version. SEP-2575, "Make MCP Stateless" (a Model Context Protocol proposal created 2025-06-18, status Final), calls the protocol version from before the proposal vPrev and a version after it vPost. For a vPrev-only client and a server supporting both, the sequence is:

1. The client sends initialization.
2. The server supports vPrev, so it answers the initialization per the spec.
3. Client and server communicate using vPrev.

This works only when the server still supports vPrev, which the proposal makes optional (MAY) for servers.